Received email in Claude for Outlook shows "Can't check this email's label" when an organization blocks a Microsoft Purview sensitivity label without one preparation step. Sensitivity label blocking, an Enterprise plan feature, is configured in Claude Organization settings, but checking labels on email also depends on an action by a Microsoft 365 admin. That action belongs ahead of blocking any label, and it is granting Microsoft Graph consent.